**Pacing a large migration**

An IT administrator named Hannah has 200 team toolkits to load into her Claude Enterprise organization over a weekend. A colleague's cleanup job, which deletes outdated ones, is scheduled for the same hours. She needs to know which key to use and how fast her loop may run.

Each upload is a call to Create Plugin in the Claude Plugins API, `POST /v1/organizations/plugins`. The accepted credential is an Admin API key with the `write:plugins` scope.

The rate limit is 60 requests per minute per organization. That allowance is shared by all Plugins API requests that create, change, or delete something, so the colleague's deletions count against the same 60. Hannah paces both jobs so that their combined writes stay within the limit.

The Plugins API is unavailable to Claude Console organizations and to organizations with HIPAA readiness enabled.